# Decision guide: will Claude Code voice dictation work in my setup?

Voice dictation transcribes speech into the Claude Code prompt. Check these points in order before running `/voice`.

**1. How do you authenticate?** Recorded audio is sent to Anthropic's servers for transcription, with no local processing, and only a Claude.ai account gives access to that service. If Claude Code uses an Anthropic API key directly, Amazon Bedrock, Google Cloud's Agent Platform, or Microsoft Foundry, dictation is not available.

**2. Where does the session run?** A local microphone is required. Cloud sessions and SSH sessions therefore cannot dictate.

**3. Which environment are you in?**

| Environment | Result |
| :- | :- |
| macOS or native Windows | Records through a built-in native module |
| Linux | Uses the native module, and falls back to `arecord` (ALSA utils) or `rec` (SoX) if it cannot load |
| Linux with no working module and neither tool | `/voice` prints an install command for your package manager |
| WSL with WSLg | Meets the WSL requirement |
| WSL without WSLg, such as WSL1 | Run Claude Code in native Windows instead |

WSLg comes with WSL2 when it is installed from the Microsoft Store on Windows 10 or 11.

**4. CLI or VS Code?** The Claude Code VS Code extension supports dictation too and needs the same claude.ai account. VS Code Remote sessions are the exception, including SSH, Dev Containers, and Codespaces. In those sessions the extension runs on the remote host while the microphone is attached to your local machine, so dictation is unavailable.